**Our nightly job archives finished sessions, and now I want it to archive individual threads too. Will it need an extra grant on Claude Models on Google Cloud (Anthropic managed)?**

It won't. If the job can already archive sessions, it holds `sessions.archive`, and that same Google Cloud IAM permission authorizes thread archiving:

```
POST /v1/sessions/{session_id}/archive
POST /v1/sessions/{session_id}/threads/{thread_id}/archive
```

Of the predefined roles, `roles/claude.user` (Claude User) and `roles/claude.admin` (Claude Admin) include `sessions.archive`. The third role, `roles/claude.viewer`, can read sessions and threads through `sessions.get`, but Google Cloud answers its calls to either archive route with an HTTP 403 error. Archiving a thread isn't checked against `sessions.update` or `sessions.delete`.